A construction project manager keeps losing track of what was decided and what is stuck during weekly Zoom check-ins. His developer already has live transcript lines and wonders what to do with them.

The AI Meeting Assistant pattern in the partner-built Zoom plugin's Meeting SDK Linux guide (anthropics/knowledge-work-plugins) appends each line to a running meeting context as "speaker: text". Every 30 seconds, an AI client analyzes that context, and the results are stored as insights:

```cpp
meeting_context += speaker + ": " + text + "\n";

if (should_analyze()) {
    std::string analysis = ai_client.analyze(meeting_context, {
        "extract_action_items",
        "detect_decisions",
        "identify_blockers"
    });
    meeting_insights.push_back(analysis);
}
```

When the meeting ends, both the context and the insights go into a summary, which is saved to a database and emailed to participants:

```cpp
void onMeetingEnded() {
    std::string summary = ai_client.summarize(meeting_context, meeting_insights);
    save_to_database(meeting_id, summary);
    send_email_summary(participants, summary);
}
```